**URL mode elicitation and existing MCP security measures**

URL mode elicitation, defined by Model Context Protocol (MCP) proposal SEP-1036 (created 2025-07-22, Final), sends users to a URL for interactions that bypass the client. According to the proposal, it works within the existing MCP authorization framework, and MCP authorization is not affected. It follows the Security Best Practices regarding token handling. It also maintains the separation of concerns between client-to-server authorization and server-to-third-party authorization. SEP-1036 is a historical record, with the current specification authoritative.